**`file`, `chunk` and `file_end` in a Hardware Buddy folder push**

`file`, `chunk` and `file_end` are the three commands with which the Claude desktop app sends each file of a dropped folder to a Hardware Buddy device over Bluetooth LE. `file` gives the `path` and `size`, repeated `chunk` messages carry base64 data in `d`, and `file_end` finishes the file. The `n` value in a chunk ack is the number of bytes written so far, while in the `file_end` ack it is the final size.

```
desktop:  {"cmd":"file","path":"manifest.json","size":412}
device:   {"ack":"file","ok":true}
desktop:  {"cmd":"chunk","d":"<base64>"}
device:   {"ack":"chunk","ok":true,"n":<bytes_written_so_far>}
          ...repeat chunk until file is done...
desktop:  {"cmd":"file_end"}
device:   {"ack":"file_end","ok":true,"n":<final_size>}
```